**Q: Our Claude Enterprise seats just got migrated and suddenly nobody can use Claude. Where do I look first?**

Start with your org-level spend limit settings, which you can verify in Organization settings → Usage. If an admin previously set a $0 limit on usage credits, that $0 persists after the move from Standard and Premium seats to usage-based Claude Enterprise seats. The org-level limit now applies to all consumption rather than just usage credits, so a $0 value blocks all access, and users may be locked out immediately after migration. Whenever people lose access unexpectedly following this migration, the org-level limit is the first setting to check.